A museum group holds the Amazon S3 bucket for a Claude-based visitor guide. Reviewing the setup, its cloud engineer finds `kms:Decrypt` granted to several Anthropic roles and asks the guide's developer whether those roles can call the key directly to decrypt.

In the Enterprise Frontier Safeguards (EFS) customer-held bucket template, the grant works only through S3. The verify, transcripts and review IAM roles each carry this statement, where `RetentionKey` is the KMS key that encrypts the bucket:

```yaml
- Sid: EncryptAndDecryptThroughS3
  Effect: Allow
  Action: ["kms:GenerateDataKey", "kms:Decrypt"]
  Resource: {"Fn::GetAtt": [RetentionKey, Arn]}
  Condition:
    StringEquals:
      kms:ViaService: {"Fn::Sub": "s3.${AWS::Region}.${AWS::URLSuffix}"}
```

The `kms:ViaService` condition does the enforcing. Set to `s3.${AWS::Region}.${AWS::URLSuffix}`, it allows `kms:GenerateDataKey` and `kms:Decrypt` when the call comes by way of S3 in the stack's region. The developer can send the engineer this statement as the answer for all three roles.